A file name or piece of error text can still appear in a Claude for M365 usage event when it is in a field that the Office add-in does not recognize as carrying such text. Removal goes by field name and covers the fields known to hold file names, file paths, error text, and connector and tool names. Separately, an unsalted hash of the path or address accompanies events that load an Excel workbook or a PowerPoint presentation. The name-matching step is the filter that the add-in applies before sending usage events to Anthropic.